**Telemetry destinations in the Claude API**

A telemetry destination tells the Claude API where to send an organization's OpenTelemetry data. You register one with `POST /v1/organizations/telemetry_destinations`. The request body has two required parameters: `endpoint_url`, the base URL of your collector's OTLP/HTTP endpoint, and `workspaces`, which chooses the workspaces that the destination covers. The parameters `display_name`, `headers` and `traces` are optional, and so is the `anthropic-version` request header.

The smallest request body looks like this:

```json
{
  "endpoint_url": "https://gateway.example.com",
  "workspaces": { "type": "all" }
}
```

The `workspaces` object takes one of three types. With `"all"`, the destination covers every workspace of the organization, and no `workspace_ids` list is accepted. With `"include"`, it covers only the workspaces on its list. With `"exclude"`, it covers every workspace except the listed ones.

A new destination begins in state `enabled`. An organization can hold no more than 10 destinations, and disabled destinations count toward those 10.

The body above omits `traces`, so every trace setting takes its default. That object holds four settings: `content_mode`, `enabled`, `endpoint_url` and `max_content_bytes`. Its `enabled` flag decides whether the destination receives traces. The flag is true by default on create and cannot be null.

When a collector expects authentication, the `headers` map carries it. The Claude API sends those request headers with every delivery, and a typical entry is `authorization`. The values are write-only in practice: the API never returns them, and a read of the destination shows only `header_names`.